Task 1 (Company Research) is part of the initiating-coverage skill, which ships in the equity-research vertical plugin of Anthropic's GitHub repository anthropics/financial-services. It researches a company's business, management, competitive position, industry and risks. The task is fully independent, with no prerequisites, and needs only a company name or ticker symbol. Its output is a Company Research Document of 6,000-8,000 words.